A rejected draft went live on a client's feed, and the developer of the TypeScript social-media scheduler can't see why. Her code saw Claude's request to publish, decided against it, and pushed Claude's message back into the conversation with nothing after it.

In the tool runner (beta) of the Claude API TypeScript SDK, pushing only the assistant turn leaves the calls unanswered, so the tools still run. Denying a call from the loop, known as a take-over, requires the assistant turn plus a user turn of results:

```typescript
runner.pushMessages(
  { role: "assistant", content: message.content },
  { role: "user", content: toolResults }
);
```

Here `message` is the yielded assistant message, and `toolResults` must hold a `tool_result` for every call in it. If Claude asked to publish two posts, both need an answer before the function is stopped. She should also limit the number of turns.